A nurse manager joins a staffing call ten minutes late because the previous meeting ran over. She does not want to interrupt to ask what she missed, but she needs to know whether anyone assigned her something.

Zoom AI Companion's In-Meeting Questions feature is built for that moment. It lets users catch up on missed parts of a meeting by asking the assistant directly. She could ask "What were the key points just discussed?" or "Was my name mentioned?", both examples given in Anthropic's case study on Zoom. The case study says the feature helps combat the fatigue and distraction that often come with back-to-back meetings. AI Companion is Zoom's AI assistant, powered by Anthropic's Claude together with other third-party models.